Moving an agent from the Messages API to Managed Agents on the Claude API doesn't narrow the models that reason between tool calls with available status. Claude Mythos Preview and Mythos 5.2, 5.1 and 5 qualify in either API, and so do Fable 5.2, 5.1 and 5. The Opus versions are 5.6, 5.5, 5, 4.8, 4.7 and 4.6. Sonnet contributes 5.6, 5.5, 5 and 4.6, and Haiku contributes 5.5. The capability these models share is interleaved thinking.